**Q:** Total beginner here. I have a Go client and an environment set up for Claude Managed Agents. What order do the remaining calls go in? I was about to open a session next.

**A:** Create the agent before the session. A session has to point at an agent that already exists, which makes `client.Beta.Agents.New()` the required first step:

```go
agent, err := client.Beta.Agents.New(ctx, anthropic.BetaAgentNewParams{
    Name: "Coding Assistant",
    Model: anthropic.BetaManagedAgentsModelConfigParams{
        ID: "claude-opus-5-6",
    },
    System: anthropic.String("You are a helpful coding assistant."),
})
```

The agent object carries the model, system prompt and tools. Once it exists, pass `agent.ID` to `client.Beta.Sessions.New`. Agents are persistent, so do this creation once during setup, store the ID, and reuse it for later sessions instead of repeating the call per request.